A travel-planning assistant adds today's weather to the top of its system prompt on every turn. Several messages into a trip discussion, the developer suspects that Claude's earlier reasoning is no longer carried forward, even though the code sends it back each time.

Preserved thinking on the Claude API explains the symptom. A `thinking` block, which holds Claude's reasoning from a turn, stays valid only while three things ahead of it remain unchanged: the `system` prompt, the `tools`, and the earlier messages. Rewriting the system prompt with fresh weather is an edit to that history, so the blocks that follow it become invalid. Swapping tool definitions or trimming old messages has the same effect.

The `claude-api` skill in Claude Code can locate and fix such edits. Open the repository that builds the requests and run:

```text
/claude-api preserved-thinking-migration
```